An event-planning company's agent updates Asana tasks for weeks before each conference. Its developer knows that access tokens expire, so he has planned a scheduled job that fetches a new one and overwrites the stored copy.

Claude Managed Agents removes the need for that job when the credential has the right type. Credentials for MCP (Model Context Protocol) servers live in a vault, the store that Anthropic manages, as either `mcp_oauth` or `static_bearer`. Tokens in an `mcp_oauth` credential are auto-refreshed through the standard OAuth 2.0 `refresh_token` grant. He stores the Asana login as `mcp_oauth`, supplying the `refresh_token`, with `mcp_server_url` set to the address of Asana's MCP server, and attaches the vault through `vault_ids` on session create. The platform then refreshes the token and injects it when the agent connects to that URL.